**Okay, I'm puzzled: instead of an answer, the Claude API handed me a block with `toolu_abc123` in it. What is this thing, and is something expected of me?**

That is a `tool_use` block, and yes: in a Claude Messages API response it signals that you should send a result back.

```json
{"type": "tool_use", "id": "toolu_abc123", "name": "get_weather", "input": {"location": "Paris"}}
```

Three fields matter. `name` identifies the tool, here `get_weather`. `input` holds the arguments, here `{"location": "Paris"}`. `id` identifies this particular call, which is the `toolu_abc123` you noticed.

Get the weather for Paris, then make another request that carries the output in a `tool_result` block. Copy the `id` into that block's `tool_use_id` field, and send it in a message with `"role": "user"`.